**Q: Reviewing a pull request that swaps `messages.create()` for `client.messages.parse()` in our Claude extraction job. What do we actually gain? It also passes `output_format`, which I don't recognize.**

Approve the swap. For structured outputs, the Claude API feature that holds replies to a JSON schema, `client.messages.parse()` is the recommended call because it validates the response against your schema automatically.

The `output_format` argument is legitimate too. It is a convenience parameter that some SDK methods accept, and `.parse()` is one of them. The canonical API-level parameter is `output_config.format`, so any code path that still calls `messages.create()` directly should use `output_config: {format: {...}}` instead.